**Catching unclassified and unscanned plugins**

A security job on the Claude Enterprise Plugins API can be tightened with one or both of two extra tests. To include privileged plugins, unclassified ones (`null`), and whatever reach values appear in the future, flag on `reach` not being `contained`. To include plugins with no completed scan reported, flag on a `null` in `content_scan` or in `content_scan.assessment`. Be aware that with content scanning turned off, the scan test may match all of your plugins.